**What deleting a group does to plugin access**

Cleaning up a role-based access control group in User management can change which plugins Claude Enterprise members have, because the deletion strips that group's settings from every plugin. Take a member of Design (`auto_install`) and Support (`available`). The member gets `auto_install`, since the most permissive group value wins in the order `required`, `auto_install`, `available`, `not_available`. With Design deleted, `available` applies. With no setting-holding group left, the organization-wide value applies. These per-group values are the installation settings exposed by the Plugins API.